**Planning cache breakpoints for an agent with a shell tool**

When adding prompt caching to a Claude API agent, it helps to separate tools with particular caching behavior from tools without any. Web fetch and browser use sit in the first group. The bash tool sits in the second, as a standard client tool that caching treats in no special way. The normal approach is enough for it: mark the final entry of the `tools` array with `cache_control: {"type": "ephemeral"}` to cache the tool definitions.